Helen closed her allotment society's old web account and deleted its password from Claude an hour ago. Tidying up her notes, she wonders whether the password is now gone from everywhere or whether a copy lingers.

A copy can linger for a while. Anthropic backs up the database behind Claude's saved logins, the beta feature that lets Claude sign in to websites and is rolling out gradually on Pro, Max, and Ultra plans in the US. The backups exist so that the data can be recovered after an outage, and they are encrypted. A password can remain in them for up to about three weeks after it leaves the list. That window covers three cases: passwords she removed, passwords she replaced, and passwords that expired, which happens 90 days after the last save. Her removal still deleted the password, site, and username from her saved logins.